**Q: I'm new to the Claude API and keep seeing different "keys" mentioned. How many kinds are there, and which do I want?**

Two. Either one is a secret that you create and then send with each request, and each is named for its main job.

- A **Developer API key** works with the APIs that call Claude, such as Messages, Files, and Managed Agents.
- An **Admin API key** works with the APIs that manage an organization and report on it, such as the Admin API and the Compliance API.

For an application that sends messages to Claude, pick the Developer API key. For a script that invites members or reads your organization's usage, you are in Admin API key territory.